A `curl` request to the discovery document is the reachability test for an Idira Secure Workload Access (SWA) issuer used with Claude Workload Identity Federation. Substitute your own `oidc_discovery_url`, attach no credentials, and run it from outside your network:

```bash
curl -sS "https://acme.secretsmgr.cyberark.cloud/api/swa/trust-domains/prod.example.com/.well-known/openid-configuration"
```

In the response, `issuer` has to equal your issuer URL exactly. Next, request the `jwks_uri` URL and confirm that `keys` has entries. Passing both checks shows Anthropic can fetch the trust domain's public keys.